**Suppose I want a Claude API federation rule keyed on an attribute of my own choosing in the Okta token. Which side do I configure, Okta or Anthropic?**

Both, starting with Okta. Open the **Claims** tab of your custom authorization server and add the claim to the access token. Next, in the Anthropic federation rule for Workload Identity Federation, match on that claim in one of two ways: the `claims` map, or a `condition` written in Common Expression Language (CEL).

This whole step is optional. Without custom claims, the rule can match the `sub` claim, which Okta sets to the service app's Client ID for tokens issued through `client_credentials`. Custom claims are for cases where you want to match on something other than the Client ID.